Lucía builds a recipe assistant and wants replies to appear word by word. Her connection opens without complaint, but each reply lands as one finished block. Nothing in the logs looks wrong, so she suspects her rendering code.

The cause may be upstream of the interface. In Claude Managed Agents, live previews are requested by passing `event_deltas=["agent.message"]` when opening a session or thread stream under the `managed-agents-2026-04-01` beta header. If the stream connects but only ever delivers buffered events (complete `agent.message` records with no `event_delta` pieces), the `event_deltas` parameter was stripped rather than rejected. That is the signature of a beta header that doesn't carry the feature, and no error announces it.

Two other conditions are worth ruling out. In Python, `event_deltas` on thread streams needs `anthropic>=0.118.0`. A connection opened after a model request started also receives no deltas for that in-flight request.